Temporary AWS credentials reach a GitLab job running Claude Code on Amazon Bedrock as `AWS_ACCESS_KEY_ID`, `AWS_SECRET_ACCESS_KEY` and `AWS_SESSION_TOKEN`. The tool `jq` reads them from `.Credentials.AccessKeyId`, `.Credentials.SecretAccessKey` and `.Credentials.SessionToken` in `/tmp/aws_creds.json`. To produce that file, the example job for Claude Code GitLab CI/CD (beta) saves the GitLab-minted OIDC token `$GITLAB_OIDC_TOKEN` to `/tmp/oidc_token`, the path named in `AWS_WEB_IDENTITY_TOKEN_FILE`, and exchanges it with `aws sts assume-role-with-web-identity`:

```bash
aws sts assume-role-with-web-identity \
  --role-arn "$AWS_ROLE_TO_ASSUME" \
  --role-session-name "gitlab-claude-$(date +%s)" \
  --web-identity-token "file://$AWS_WEB_IDENTITY_TOKEN_FILE" \
  --duration-seconds 3600 > /tmp/aws_creds.json
```